Two versions of a recipe-planning assistant run side by side on Claude Managed Agents, one on Claude Haiku 4.5 and one on Claude Haiku 5.5. The developer never configured any reasoning step, yet the newer model appears to deliberate before answering far more often, and she suspects a misconfiguration.

Nothing needs to be wrong. When no thinking setting is sent, Claude Managed Agents applies its own thinking settings for each model, so leaving the setting out does not make the two models behave alike.

Anthropic's internal set of 79 scripted agent tasks shows the gap. With Claude Haiku 5.5's effort at `medium` and no thinking setting or output limit sent for either model, Claude Haiku 5.5 used thinking in 59% of requests and Claude Haiku 4.5 in 22%. She should read her side-by-side results as a comparison of each model as served, rather than at equal settings.